**Controlling how often Claude Code's advisor runs**

Claude Code's advisor tool, a deprecated feature through which Claude consults a second model mid-task, has no setting that caps its calls and none that forces them. Control comes through the prompt. You can request a consultation the same way you would request any other tool:

```
consult the advisor before you continue
```

If you want Claude to consult the advisor more often or less often over the course of a task, state that preference in your instructions.